**When sending a customer back through approval is worthwhile**

Suppose your app turned off operator-only authentication, which means that your service account alone can't bill customers in Claude Platform OAuth linked billing (beta). You have no refresh token for a customer, or refreshing fails with `invalid_grant`. Here a new link is the right fix. In other situations, the same organization linking again changes nothing: the request uses a refused credential, the organization isn't eligible or lacks billing, or only Anthropic can see the problem. All of these come back from the Claude API as `403 user_profile_not_billable`.